**No webhook and no email, but the bucket is failing**

When your bucket and buckets at other organizations begin failing on one day, both storage events and the notification emails might not reach you. A late subscription leaves a narrower gap: a failure that came before you added the events to an endpoint might bring no `external_storage.failed`. These gaps affect customer-owned storage under Claude API organization webhooks (beta). The bucket's record still helps, since `status.healthy` is `false` for the earlier failure and usually `false` for the same-day one.